# Worked Example: Exploring Exoplanet Data with Claude

Nadia, a bench biologist, is taking the Claude Academy course AI Fluency for Scientists (beta) and has reached lesson 33, "Push the visualization capabilities: ask what it can show you." It takes 5 minutes.

From the three open datasets on offer, she picks the spreadsheet listing every confirmed planet outside our solar system, with size, mass, orbit and distance. It comes from the NASA Exoplanet Archive, which Caltech operates. She notes that the archive should be credited if she publishes from this data.

Her instinct is to request a kind of chart she already knows. The lesson argues for a different order. AI can make detailed 3D renderings, animations and interactive figures that a scientist might not have the time or skills to produce, and nobody can request something they don't know is possible. Having attached the file and asked for a two-line summary, she sends the lesson's prompt:

```
What could you show me from this data that I might not know you can make? Give me three ideas, including 3D, animated or interactive figures. For each one, say what I would see that I can't see now.
```

She picks the second idea and sends "Build idea number 2."

Before going further, Nadia opens the spreadsheet and compares three values in the figure with the data behind them. The course recommends this check because a first version may contain a wrong label, missing points or a control that does nothing. Suppose she finds that one control has no effect when she uses it. She tells Claude what she sees and asks it to fix the control, then moves on to making the figure more interactive.